**Q: Once my custom skill is built, I take it I can just ask for it in ordinary words, like the built-in ones?**

That is the intent. The `build-agent` skill in Anthropic's Small Business plugin tells Claude to add the new skill to `smb-router`, the plugin's router, so that plain-English requests reach it. Claude is also told to record the trigger phrases the owner actually uses. If the task is recurring, the skill has Claude offer to schedule it. According to `build-agent`, scheduling is what converts "a skill I could run" into "something that happens without me," which it describes as the outcome the owner wanted.